An IT administrator at a logistics firm is asked to set up company-wide search, but some of the firm's tools are missing from the plugin's default configuration. He needs to know whether that rules the plugin out.

For the Enterprise Search plugin in the anthropics/knowledge-work-plugins repository, it does not, provided each tool has an MCP server, the component that connects a tool to the plugin. The plugin's CONNECTORS.md file says that plugins are "tool-agnostic": they describe workflows in terms of categories such as chat, email and cloud storage rather than specific products.

The `.mcp.json` file pre-configures specific MCP servers, but any MCP server in a given category works. The administrator can sort the firm's tools by category and connect a server for each one. For cloud storage, for instance, Microsoft 365 is included and Dropbox is listed as another option.